**SSH remote sessions in Claude Desktop installed from the Microsoft Store**

A Microsoft Store installation of Claude Desktop uses the app's built-in SSH client unless told otherwise. Moving it to the device's OpenSSH client costs the app its prompts: passwords, one-time codes, key passphrases, and questions about host keys that aren't on record. Prepare for this in two ways. Give users a promptless sign-in, for example a key held by the SSH agent, and have them connect to every host once from a terminal before they add it in the app. The move itself is made by setting `sshTransport` to `system-openssh`.